A genetics professor who runs a large team wonders whether a coding tool has anything to offer someone whose days are mostly decisions and data reviews. Professor Daniel MacArthur of the Garvan Institute, who works at the Centre for Population Genomics (a joint initiative of Garvan and the Murdoch Children's Research Institute), told Anthropic: "Claude Code has completely transformed the way that I work as a scientist and as a leader." He named concrete uses. He had used Claude Code to build new data visualization portals and to make sense of complex data sets. He had also used it to learn new topics and to bring together information in order to make better decisions.